`response_format` is supported with limits in the Claude API's OpenAI SDK compatibility layer. It accepts only `json_schema` with `strict: true`, and the JSON Schema limitations of Claude's structured outputs feature apply to the schema. Any other value, including `json_object` and `text`, returns a 400 error. The layer ignores `response_format.json_schema.description`, so that text belongs in a `description` inside `schema`.